Authority to protect study participants' privacy is given to the Secretary of Health and Human Services by section 301(d) of the Public Health Service Act, cited as 42 U.S.C. 241(d). Through that provision, NIH authorizes Certificates of Confidentiality, and the NIH Certificate of Confidentiality Kiosk has more details. This account appears in Section 10.1.3, Confidentiality and Privacy, of FDA-Clinical-Protocol-Template.md, an asset of the clinical-trial-protocol skill in anthropics/healthcare.